Section 14 of the GNU General Public License v3.0 closes with a statement about the effect of later versions. Those versions may give a licensee additional or different permissions. However, when a licensee chooses to follow a later version, no additional obligations are imposed on any author or copyright holder as a result. The clause is part of the GPLv3 text in THIRD_PARTY_NOTICES.md in the anthropics/skills GitHub repository.